**Q: My agent's script got an error on a tool call right when the session ran out of budget. It retried, and then the script was ended. Bug?**

That is the expected behavior in Claude Managed Agents (beta, header `managed-agents-2026-04-01`) for a session with async tools. A session budget has a cap, and once the session reaches it, new calls don't run. The first call that a script makes at the cap comes back to it as an error.

The retry explains the rest. When a script makes another call after that error, the server ends the script. It doesn't do so instantly: it waits until the calls that the script already has open have their results.